**Q: Doesn't `disable-model-invocation: true` turn a Claude Code slash command off completely?**

No, the command keeps working for people. With `disable-model-invocation: true` in its YAML frontmatter, a slash command can be invoked only by a user typing `/command`, meaning a slash followed by the command's name. What changes is that the command is no longer available to the SlashCommand tool, which Claude would otherwise use to invoke it programmatically. The frontmatter reference in the plugin-dev plugin's command-development skill calls this setting "Safer for sensitive operations". One of its examples is:

```yaml
---
description: Delete all test data
disable-model-invocation: true
---
```

Here a user can still type the command, but Claude cannot trigger it through the SlashCommand tool.